An activity feed for a podcast-production agent needs an icon on every row: one for a new note, one for an edit, one for a removal. The developer's first plan was to compare neighbouring texts and guess which kind of change had happened.

No guessing is needed in Claude Managed Agents (beta). The agent's notes are memories, the text documents held in a persistent memory store, and every change to one produces an immutable snapshot called a memory version (`memver_...`). Each version carries an `operation` field with one of three values: `created`, `modified` or `deleted`. The feed maps each value to an icon. The same field works as a list filter, so a "removed notes" tab is a single call:

```http
GET /v1/memory_stores/{memory_store_id}/memory_versions?operation=deleted
```

Send `anthropic-version`, an API key and `anthropic-beta: agent-memory-2026-07-22`. Adding `managed-agents-2026-04-01` as well causes a 400.